**How to turn on computer use in Claude Code for a Team or Enterprise organization**

Computer use is the feature that lets Claude click and type in approved desktop apps at a user's direction. These steps follow Anthropic's Claude changelog entry of December 4, 2026, which announced computer use in Claude Code as a beta.

1. **Confirm the plan.** The beta was announced for Team and Enterprise plans. Anthropic said it was rolling out gradually to eligible organizations on those plans.

2. **Find out whether computer use is already on for the organization.** If it is, the work is finished. Anthropic states: "If computer use is already on for your organization, you don't need to turn on anything else for Claude Code."

3. **If it has not been turned on, identify who does so.** Computer use is off by default. The roles Anthropic names for turning it on are the organization's Owners and Primary Owners.

4. **Enable it in settings.** An Owner or Primary Owner opens Organization settings > Capabilities and turns computer use on there.

The steps reduce to two cases. An organization that enabled computer use earlier has no further switch to set for Claude Code. An organization still at the default has the feature off until an Owner or Primary Owner changes it under Organization settings > Capabilities.